**Briefing: the Answering Service Care plugin**

Answering Service Care is a plugin in the Claude plugin marketplace on claude.com. The name refers to two things, because the company that makes the plugin is also called Answering Service Care. Its listing appears at https://claude.com/marketplace/plugins/answering-service-care, where the maker is credited with the words "Made by Answering Service Care" and a "Plugin source" entry offers a "View source" link.

The listing describes four things that a user can do with the plugin:

1. **Messages.** The user can check their Answering Service Care messages.
2. **Follow-up.** The user can set up follow-up To Dos.
3. **On-call details.** The user can update who is on call and how that person is reached.
4. **Balance.** The user can see their balance, along with a secure link to pay in the Client Portal.

Two of these functions, checking messages and seeing the balance, show information to the user. The other two make changes, since setting up a To Do creates something and updating the on-call details alters them.

For payment, the listing names the Client Portal as the place where paying happens. The plugin's part, as described there, is to display the balance and supply the link, which the listing calls secure.